**The assistant turn as the unit for thinking settings**

The assistant turn in the Claude API covers an entire tool loop, meaning all the requests in which Claude calls tools and receives their results. It closes only when Claude gives its full response. A user message holding tool results doesn't start a new turn; it extends the current one. Each turn runs under a single thinking setting, so a new value for the `thinking` parameter belongs on the next turn, after the current one is finished.